**Rotating an MCP tunnel's CA without an outage**

*We issue certs from our own PKI. I figured a tunnel has exactly one CA, so swapping it means downtime. True?*

No. An MCP tunnel on Claude Platform (research preview) can have as many as two active CA certificates at once, and that overlap makes zero-downtime rotation possible: the replacement can be registered while the current one is still active.

Upload a CA certificate through the Tunnels REST API:

```
POST /v1/tunnels/{tunnel_id}/certificates
```

As with all Tunnels API calls, the request needs a bearer token from Workload Identity Federation with the `workspace:manage_tunnels` scope, plus `anthropic-version: 2026-10-21` and `anthropic-beta: mcp-tunnels-2026-06-22`. Two is the ceiling for active CAs on a tunnel.